Different layers of a server often see different parts of a request: middleware looks at headers, while scanning code works on the parsed body. In an AI security server for Inference hooks, a feature only Claude Enterprise organizations can use, both layers can find the delivery's unique identifier without passing it between them. Anthropic places the same value in two spots on each request. The layer that handles headers takes it from `webhook-id`, and the layer that handles the body takes it from `request_id`.